To save a step, the deploy script of a meeting-minutes service writes a single identity-provider token to disk and points every setting at that file. Its federation rule, which governs access to the Claude API, has a blank audience.

For Linked billing, a Claude Platform OAuth beta feature, this usually won't fit. A blank rule expects `https://api.anthropic.com`, while the client assertion sent to `auth.claude.com` needs the app's **Expected audience** as its only audience, and the two usually differ. The script should request one JWT per audience and store them separately.

The federation JWT goes in the file named by `ANTHROPIC_IDENTITY_TOKEN_FILE`, which the SDK and CLI read. The client assertion goes in the file named by `CLIENT_ASSERTION_FILE`, which Python callback code can load like this:

```python
assertion_file = Path(os.environ["CLIENT_ASSERTION_FILE"])
client_assertion = assertion_file.read_text().strip()
```